# Comparison: connectors in Claude at work and outside of work

When Anthropic announced new connectors for the Claude apps on April 23, 2026, it gave one example from work and one from everyday life. Connectors link Claude to outside apps so that it can access them for the user.

| | Work example | Everyday example |
|---|---|---|
| Person | A product manager | Someone who wants a weekend hike |
| Apps | Amplitude, Canva and Asana | AllTrails |
| First step | Pull a query from Amplitude | Ask Claude to recommend a hike |
| What follows | Turn the query into a Canva deck, then drop the link into Asana for the team | AllTrails surfaces nearby trails that match the person's preferences |
| Pattern shown | Several apps used together | Recommendations refined by asking for something shorter, more scenic or dog-friendly |

Both examples take place in one conversation with Claude, and the user never leaves it.

The work example illustrates a finding that Anthropic reported: people often connect multiple apps and use them together in a single conversation. The April 2026 release extended that functionality to more tools used outside of work. AllTrails was one of fifteen connectors that became available that day. The others were Audible, Booking.com, Instacart, Intuit Credit Karma, Intuit TurboTax, Resy, Spotify, StubHub, Taskrabbit, Thumbtack, Tripadvisor, Uber, Uber Eats and Viator, and Anthropic said that more were coming.